Claude Code users deciding whether to hand work to a subagent face three questions: when delegation helps, how to direct it, and when the overhead outweighs the gain. A subagent here means a separate Claude instance working in its own context window. Anthropic took up these questions on April 7, 2026, in a practical guide titled "How and when to use subagents in Claude Code."